A platform engineer at a bank's internal IT helpdesk has production traces of her agents and a freshly scored test set. She wants to see which combinations of agents really run together and whether any test exercises each one.

Anthropic's single-agent-loop-kit includes a script for this in its baseline step:

```bash
python3 <skill folder>/scripts/chain_coverage.py <traces file> .claude/hillclimb/<flow> baseline --exclude <router>
```

`<flow>` is the short name of the eval's results folder, and `baseline` is the variant holding the unchanged system's results. The script lists each set of agents that run together in production, the tasks that ran that whole set in the baseline, and whether they pass.

If her team had no trace export, the skill would have Claude take the chains from the router's rules and from the prompts that mention other agents, and say plainly that those chains are inferred.